**Q: Setting encryption keys for Claude Models on Google Cloud (Google managed) with a Console Admin API key: possible?**

It isn't, even when the Claude Console setting **Allow API keys to perform sensitive actions** is on. A Console Admin API key has no user or service account behind it, so it can't send the `data_controls` requests, which set encryption keys or buckets:

```
POST https://api.anthropic.com/v1/organizations/providers/google/projects/{project_number}/data_controls
POST /v1/user_profiles/{user_profile_id}/providers/google/data_controls
```

Use an access token. The project request takes the `org:admin` scope, while the user profile request needs `user:developer` or `workspace:developer` instead. A tool that takes only an API key can use a personal key or service account key scoped to the organization, with the setting on.